Between April and August 2026, two deprecation notices removed three Claude 4 models from the Claude API. The notice of April 14, 2026 covered two models and ended in their retirement on June 15, 2026. Ten days before that retirement, on June 5, 2026, a second notice named one more model, which was retired on August 5, 2026. The April pair was Claude Sonnet 4 (`claude-sonnet-4-20250514`) and Claude Opus 4 (`claude-opus-4-20250514`). The model in the June notice was Claude Opus 4.1 (`claude-opus-4-1-20250805`).